**Decision guide: did a Claude Code 2.1.334 improvement reach your setup?**

Several improvements in the December 1, 2026 release carried conditions. Find your situation below.

**You use an API key, Bedrock or Google Cloud's Agent Platform.** The account email check began running in these setups. It was also extended to refuse your git email as a client's identity. To stop the check, disable the Privacy plugin.

**You use Bedrock with application inference profiles in VS Code.** If you are in the new look of Claude Code in VS Code, the model menu replaced each profile's long ARN with a model family or a short ID. The tooltip kept the full ARN.

**You open VS Code through SSH, WSL or a container.** Long conversations finished loading faster in these remote windows if you were on a Pro or Max plan and had no mods installed. Both conditions applied together.

**Your code is on GitHub Enterprise Server.** In a Claude Code on the web cloud session, asking Claude which repositories you can add could return those repositories too. Connecting your account on that server came first; the improvement applied once that was done.

**You manage Claude Tag for Slack.** When adding plugins and skills to a channel or workspace in admin settings, you could search the rest of your organization's library if you were an Owner or one of some admins.

The installed version is shown by:

```
claude --version
```